A genealogy society's volunteer is forecasting usage for a tool that answers questions about old parish transcripts. Each reply shows the supporting passage, often longer than the answer itself, so her spreadsheet adds the length of every quotation to the output column.

That addition overstates the figure. The tool sends transcripts to the Claude Messages API as `search_result` blocks with `"citations": {"enabled": true}`, and the quotations arrive in the `cited_text` field of each `search_result_location` citation. Text in `cited_text` is not counted toward output tokens.

The field can be long because it holds the complete text of every cited block. Claude cites whole text blocks, so a three-paragraph block comes back in full on a supported model such as `claude-sonnet-5`. She can remove the quotation term from her output estimate and keep displaying the passages.